After disabling location use for web search in her company's Claude Enterprise Plan settings, IT lead Amara hunts for a second switch that would stop Anthropic from estimating location altogether. She can't find one and suspects a permissions problem.

Her permissions are not the issue, because this use cannot be toggled off. On commercial products such as Claude for Work and the Anthropic API, Anthropic uses IP address and other signals to infer coarse-grained location at the country/region level. It does so for three reasons: to ensure that usage of Claude complies with its terms, to prevent abuse, and to show users the features available in their region.

Anthropic treats this collection as necessary to protect its users and its business. Amara can read more in Anthropic's Privacy Policy.